Two colleagues at a travel startup want to try itinerary prompts against the Claude API straight from a terminal. Marco works on a Linux desktop, and Dana has a Mac where she installs her tools with Homebrew.

Both need `ant`, the command-line tool that signs in to the Claude API and sends requests to it. Marco uses the curl install script, which works on macOS, Linux and Windows Subsystem for Linux (WSL):

```bash
curl -fsSL https://platform.claude.com/install/ant.sh | sh
```

Dana could run that same command, because macOS is one of its supported systems. She has a second choice as well, the Homebrew install for macOS:

```bash
brew install anthropics/tap/ant
```

Whichever route each of them takes, the next step for a CLI sign-in is `ant auth login`.